Production alert triage had eaten into the time of a lean engineering team at Insight Health as its customer base grew. Over the three months before September 14, 2026, Anthropic reported, the company handed alert investigation, ticket filing and de-duplication, pull request review, and the carrying of context between threads to an agent in its engineering and support Slack channels, which hold no protected health information (PHI). Hiring, vendor negotiation prep, general business operations and contract reviews that check terms against call transcripts went to it as well. The agent was Claude Tag (beta), Anthropic's Slack teammate.